`summary` and `findings` are the two required inputs of `report_findings`, the custom tool that ends a subagent's task in Anthropic's orchestration mode example (Claude API, Python SDK, `claude-opus-5-6`). A subagent, one of the parallel agents assigned a single subtask, is told to call it exactly once. The `summary` is two or three sentences of synthesis. Each entry in the `findings` array must include:

- `claim`: the finding, in one sentence
- `evidence`: how it was verified (file, line or command output)
- `severity`: `high`, `medium`, `low` or `info`